An internal HTTP proxy at a furniture retailer forwards product-question traffic to Claude. The host and path are hard-coded for Amazon Bedrock, and the team is moving to Claude Platform on AWS, which Anthropic operates. The developer has to know where to point the proxy.

Claude Platform on AWS has its own host and uses the Claude API's path format:

| Offering | Base URL | API format |
| --- | --- | --- |
| Claude Platform on AWS | `aws-external-anthropic.{region}.api.aws` | Claude API, `/v1/{endpoint}` |
| Bedrock `bedrock-mantle` | `bedrock-mantle.{region}.api.aws` | Messages API at `/anthropic/v1/messages` |
| Bedrock `bedrock-runtime` | `bedrock-runtime.{region}.amazonaws.com` | Converse / InvokeModel |

The proxy's host becomes `aws-external-anthropic.{region}.api.aws`, with the AWS region filled in. If the retailer is leaving `bedrock-mantle`, the `/anthropic` path prefix goes away. If it is leaving `bedrock-runtime`, the domain ending moves from `amazonaws.com` to `api.aws`, and Converse or InvokeModel calls give way to Claude API endpoints.